A platform team lead sees a subagent and two skills using context in her company's agent, and nobody remembers which plugin brought them in.

The TypeScript Agent SDK answers this in the `getContextUsage()` response. On Agent SDK v0.3.304 or later, entries in `agents` and in `skills.skillFrontmatter` can carry `pluginId`, which names the entry's plugin in the form `name@marketplace`.

```typescript
const usage = await q.getContextUsage(); // q is the Query from query()
for (const agent of usage.agents) {
  console.log(agent.agentType, agent.pluginId, agent.tokens);
}
```

Two cases need care when she reads the output. An entry that doesn't come from a plugin has no `pluginId` at all. And when a plugin didn't come from a marketplace, the part after `@` names its origin instead, such as `inline` for a plugin loaded through the `plugins` option.